An engineer documenting the architecture of a sports-league scheduling app is filling in a table with one row per Claude capability the app uses. For the piece that runs shell commands, two cells are still blank: where it executes and how it is classed for data retention.

That piece is the bash tool, `bash_20250124`. It is a client-side tool, so commands run in the developer's own environment: Claude names a command in a `tool_use` block, and the scheduling app executes it in a bash session it owns. On data retention, the tool is eligible for zero data retention (ZDR). The eligibility carries an exception, since restrictions apply to Covered Models, and the table entry should record that condition next to the word "eligible."